**Q: My cleanup code interrupts threads by ID without checking their state first. Is it safe to do that to threads that already finished?**

It depends on how they finished. In Claude Managed Agents (beta), a `user.interrupt` aimed at a thread that is idle with the stop reason `end_turn` or `budget_reached` is a no-op, so nothing happens to that thread. A terminated thread is a different case: naming one in `session_thread_id` returns a 400 error. Your cleanup code should skip terminated threads or handle that 400. Idle on `requires_action` is another distinct state: interrupting a child thread there closes its pending tool calls with error results, with separate rules for a dynamic workflow run's thread.